A novel-editing assistant holds week-long conversations with authors. It shrinks the history whenever a chapter is finished and also trims material from the context as it goes. The team now wants replies to start sooner by no longer resending the conversation.

Message threads, in beta on Claude Platform, do that: they stop the resending while a thread lasts and lower time to first token, though not cost. They conflict with this design, however. Threads don't support compaction on demand, which is what the chapter-end step uses, and they don't support most context editing.

On the Claude API, Claude Platform on AWS, and Claude in Microsoft Foundry, threads accept one form of threshold compaction, meaning compaction at a token threshold. The team must either rework its history management around that form or leave these conversations off threads.